**A lookup fails on a value that looks identical**

A tool handler receives a key that appears correct in the logs, but the dictionary lookup misses. If the application came from Claude Sonnet 4, check for a newline at the end, because Claude Sonnet 5.6 keeps trailing newlines in string values. Code that slices or pattern-matches raw argument text faces a different hazard when moving from Claude Haiku 4.5, Claude Sonnet 4.5 or Claude Sonnet 4: the escaping may not match what it expects. For that, read Claude Sonnet 5.6's tool call arguments with a standard JSON parser.